`traces/<id>.json` is the trace file that the built-in hillclimb adapter reads for a transcript. The adapter, which turns an eval run directory into state for the report renderer, takes the file directly as a `Turn[]` list. Every tool call is a separate entry shaped `{role: "tool_call", name, content}`, and every tool result is a separate entry shaped `{role: "tool_result", content}`.

```json
[
  { "role": "user", "content": "What is 6 * 7?" },
  { "role": "tool_call", "name": "calculator", "content": "{ \"expr\": \"6 * 7\" }" },
  { "role": "tool_result", "content": "42" },
  { "role": "assistant", "content": "42" }
]
```